An engineer at a travel-booking company is building an internal dashboard that shows her reviewers which open safety matters need attention. Her first call, the one meant to fetch the list, comes back with 403. A colleague trying it gets 401, and on another attempt 404.

All three codes point to the same remedy when the request is for listing Safety Cases through the Safety Cases API. If that list request returns 401, 403, or 404, compare your setup against each step for getting access to the Safety Cases API. The engineer should walk through those access steps one at a time, without assuming any is complete, and then send the list request again. This advice covers listing cases. Requests to read a flagged message, called message reads, have their own fixes for those same status codes.